**Q: I've fetched all the public reference data for the anthropics/healthcare fraud-detection skill. Where do the actual claims and member records come from?**

They come from the payer. Six tables are payer-supplied and not public: `claims`, `claim_lines`, `claim_dx`, `members`, `enrollment` and `inpatient_stays`. Their contents originate in the customer's claims system or 834 feeds, and they are mapped into a database file called `corpus.duckdb` by following the instructions in `LOAD-CLAIMS.md`. The reference layer, meaning the public tables in `reference.duckdb` and the policy text, never substitutes for these tables, as the skill's REFERENCE-DATA.md states. The detectors join the payer's claims against those public reference tables.